**Limits beyond the shared 600 in the Compliance API**

The shared limit of 600 requests per minute is one of several reasons for a 429 from the Claude Compliance API. The others:

- The remote (cloud) session endpoints carry a second request budget.
- The remote session list has a lower limit for `order_by=updated_at`.
- Security posture has a lower limit of its own.
- Project or file deletes in the new projects experience can exhaust a separate delete budget.

On a very large session, the local session messages endpoint might also return 429 "Server busy reading large transcripts". That response is neither a rate limit nor a limit on your organization.